**Minutes of checking ahead of the first full run**

A newly built classification eval for a Claude API app may hide wiring mistakes that would waste an entire pass. Most can be exposed in minutes with two runs through the complete pipeline. First submit the reference answers, or a variant expected to land near 100%. Then submit something that deserves to fail: the majority class, one constant answer, or empty output. The first run is the oracle, and the second is the null baseline.